**Q: I'm new to the Zoom plugin for Claude and came across "remote assist" in its cobrowse-sdk skill. Does that mean an agent can actually do things like scroll during a session, rather than only watch?**

Yes, within limits. The partner-built Zoom plugin for Claude, kept in the anthropics/knowledge-work-plugins GitHub repository, includes a Remote Assist example page in its `cobrowse-sdk` skill. That page defines remote assist as the feature that "allows approved agent interactions (for example, scrolling) during active sessions."

Two conditions come with that definition. The agent's interactions have to be approved, and they take place while a session is active. Scrolling is the one interaction the page names, and it is given as an example. For more, the page points readers to the official Features and API references.